**Unique matching for `str_replace`**

Unique matching is the rule that a `str_replace` command from the Claude API text editor tool should apply to exactly one location in a file. The command replaces the text given in `old_str` with the text in `new_str`. The developer's implementation should make sure `old_str` matches a single place, which avoids unintended edits. A successful result can confirm it, as in "Successfully replaced text at exactly one location."